Fitting several call transcripts and data exports into one session mattered to the B2B revenue team at OpusClip, which runs its call intelligence on Claude Code. Anthropic's case study credits this ability to a larger context window and says it made a practical difference for the team. That larger window came with the move from Claude Opus 4.5 to Claude Opus 4.6.